A product manager named Ingrid is drafting a roadmap for a tool that consumes the official Model Context Protocol (MCP) Registry, and her engineers want a date by which the API will be declared final. She had penciled in a quarter based on a guess. The MCP Registry Working Group's charter, last updated 2026-07-30, gave no such date: Registry API v1 GA was at the Ideating stage with its target date still TBD. A different work item was further along. Alignment between Server Card and `server.json`, the registry's server description format, was In Progress with a Q2 2026 target and @tadasant as champion. Ingrid can cite that alignment target as of the charter's date, but she should leave the v1 GA milestone unscheduled on her roadmap.